Diego has just added support for the 2026-07-28 revision of the Model Context Protocol to his server. He adds the server to the MCP Inspector without touching any settings, connects, and reads the recorded messages. The connection opens with an ordinary `initialize` request, and no `server/discover` request appears anywhere. He suspects that his upgrade failed.

The Inspector is doing what its default says. Every server has a protocol era setting, `protocolEra`, and the default value is `legacy`, which stands for MCP before the 2026-07-28 revision. In `legacy`, the Inspector sends a plain `initialize` and does no probing at all.

To exercise his new code, Diego has to opt in. In the web client he opens **Server Settings** and changes Protocol Era to `modern` or `auto`. In a catalog or config file he sets the `protocolEra` field instead.